**We finished a project and I went looking for `client.beta.organization.workspaces.delete()` to clean up its workspace. What am I missing?**

The organization workspaces resource in the Anthropic Python SDK has no delete method. The call it provides for this is `archive`, on the beta resource `client.beta.organization.workspaces`. `archive(workspace_id)` sends POST /v1/organizations/workspaces/{workspace_id}/archive, so it is a POST to an `/archive` subpath and not a DELETE request. The method returns a `BetaWorkspace`. The full set of methods directly on that resource is `create`, `retrieve`, `update`, `list` and `archive`.

```python
workspace = client.beta.organization.workspaces.archive(workspace_id)
```